To investigate suspected expense fraud, procurement irregularities or embezzlement, the people to interview are the subject, the approvers and, if they are accessible, counterparties or vendors. Email and messaging review covers the subject, approvers and counterparties. The paper trail consists of expense reports, records of who approved the expenses or transactions, vendor or contractor contracts, invoices and payment records, accounts payable and general ledger entries, system access logs, and earlier audits or reviews of the period. Anthropic's claude-for-legal repository lists these items in the financial misconduct sources checklist of the employment-legal plugin's internal-investigation skill.